**Wrike plugin for Claude: comment, user and approval tools**

The Wrike plugin for Claude has a pair of tools for each of three areas: comments, users and approvals.

```
create_item_comment
get_item_comments
get_users
search_users
get_approvals
search_approvals
```

The comment pair consists of one tool named for creating a comment on an item and one named for getting an item's comments. Users and approvals each have a `get` tool and a `search` tool on the plugin's Claude marketplace listing.